**The test request failed in its own way**

To learn whether her first try had saved anything, a florist wholesaler's developer repeated the request that publishes a new stem-pricing plugin. The repeat came back `401`.

In the Plugins API on Claude Platform, a resent Create a plugin request answers the question only through success or `409 plugin_name_taken`. Any other response is handled like an ordinary failed upload, by its status:

* `400`, `401`, `403` or `413`: that request stored nothing, so fix the cause.
* `429`: wait for the time in `retry-after`, then send it again.
* `503` with `error_code: "registration_pending"`: the plugin was created, so upload the files as a version of `details.plugin_id`.
* Any other `5xx` or no response: it might have been stored, so check again.

These readings cover one request, and SDK retries can send several per call.